A chemistry homework chat built on the Claude API tries its preferred model first on every turn. In one conversation that model declined, a second model answered, and the next few turns repeated the pattern. The developer wants to stop making two attempts per message.

The spend control that fits is staying on the fallback model, the model that answered after the refusal. Once a fallback has happened, the app sends that conversation's later turns straight to it. This saves an attempt on the first model that is likely to be declined again. On Claude Platform such an attempt can itself be billed, and the retry is charged on top of it.

In practice, the app stores the answering model with the conversation and uses it for following requests. The trade-off is that the conversation gives up the first model for those turns.